**Status 400 has more than one trigger on the Claude API**

HTTP 400, typed `invalid_request_error`, covers a problem with the format or content of a Claude API request. It is also what the API returns once usage reaches a spend limit that you set on an organization or a workspace. The Claude Code workspace is an exception, because its limits can produce a 429 instead. Read the error message to see whether it names something wrong with the request itself.